A team with OpenAI SDK code can try any Claude model on the Claude API, because no model is excluded from the feature that makes this possible. That feature is OpenAI SDK compatibility, available for all models by way of the Messages API. Picking a model means passing its Claude name, as this OpenAI Python SDK call does for Claude Opus 5.6:

```python
import os

from openai import OpenAI

client = OpenAI(
    api_key=os.environ.get("ANTHROPIC_API_KEY"),
    base_url="https://api.anthropic.com/v1/",
)

response = client.chat.completions.create(
    model="claude-opus-5-6",
    messages=[{"role": "user", "content": "Who are you?"}],
)
```